**Can I point the Claude Agent SDK's Python Redis session store example at the Redis instance we already use as a cache?**

Be careful, because eviction silently drops session data. For production use of the Redis reference adapter (`redis_session_store.py`) in the Claude Agent SDK for Python, set `maxmemory-policy noeviction`, or give the adapter a dedicated DB.

Plan for growth as well. The lists that the adapter writes are unbounded. If you need sessions to expire, implement a TTL (time to live) by calling Redis `EXPIRE` in a subclass of the adapter. It is reference code that you copy into your project, so that subclass is yours to write and maintain.